**Why would anyone review session handling for preserved thinking? I thought the check was about editing old turns.**

It is about whether a `thinking` block comes back with the conversation that produced it. On Claude API models with preserved thinking, such as Claude Mythos 5.1, the block's `signature` records the `system` prompt, the set of `tools` and every earlier message. The API recomputes that record from what you send and requires a match.

A block replayed under a different conversation can fail that match even though nobody rewrote a turn. Shared session keys and multiplexed users are the two things to look for. While reading the code, ask whether a thinking block from one conversation can ever be loaded into another conversation's `messages`.